**A correctly written hostname that the API still refuses**

Sites that Anthropic's crawler is not allowed to access cannot be placed on a web tool's permitted list in Claude Managed Agents (beta header `managed-agents-2026-04-01`), even when the hostname is well formed. A second cause of refusal depends on where the session runs. When the environment is a cloud environment whose networking is `limited`, creating or updating the session also tests the permitted domains against the environment's own host list, `allowed_hosts`. Both checks concern the `allowed_domains` field on the `web_search` and `web_fetch` config entries.